Eight skills cover accounting tasks in one Claude plugin: `journal-entry` and `journal-entry-prep` for entries, `reconciliation` for comparing balances, `financial-statements` for statements, `variance-analysis` for breaking variances into drivers, `close-management` for the month-end close, and `audit-support` and `sox-testing` for Sarbanes-Oxley (SOX) work. All eight ship together in the plugin named Finance in the Claude plugin marketplace.